Per-group connector usage rows can add up to more than the organization's total. The cause is that a user who held two RBAC (role-based access control) groups during a covered UTC day, even briefly, is attributed to both, so the rows overlap instead of partitioning users exclusively. Claude Enterprise organizations see this in the Claude API when they call `GET /v1/organizations/analytics/connectors` with a `read:analytics` key and `group_by[]=rbac_group_id`.